A wall screen in a print shop refreshes every two seconds, and each refresh fetches the session, every helper and every helper's activity to show how a big proofreading job is going.

All of those calls draw on one allowance. In Claude Managed Agents, a client's requests to retrieve or list a session, its threads and their events count toward the read limit for Managed Agents endpoints. The job is a workflow run (dynamic workflows, beta), an agent-written program executing many agents, each in a thread, so the loop multiplies quickly.

The fix is to follow the run on the session's event stream instead of polling, and have the screen update from events like `workflow_run.phase_started` and `workflow_run.status_ended`. A new connection delivers only events emitted after it opened, so after a reconnect the shop's server lists past events with a `types` filter to catch up.